**SPIRE issues my JWT-SVIDs without complaint, yet Anthropic rejects the exchange. Which SPIRE setting would you suspect first?**

Look at `jwt_issuer` on SPIRE Server. Of the SPIRE-side reasons a Workload Identity Federation exchange with the Claude API fails, the most frequent is that `jwt_issuer` differs from the URL registered as the federation issuer. That setting supplies the `iss` claim of each JWT-SVID, SPIRE's signed workload identity token.

Take this issuer registration:

```json
{
  "name": "spire-prod",
  "issuer_url": "https://oidc-discovery.prod.example.com",
  "jwks": { "type": "discovery" }
}
```

Here `jwt_issuer` should be `https://oidc-discovery.prod.example.com`. Decode a freshly fetched token and compare its `iss` with your `issuer_url`.